SuperMe, a connector listed in the Claude marketplace, addresses two audiences in its listing. The first is builders "who need to think it through with people who've done it before." The second is the people who hold that experience. For them, SuperMe describes itself as a way to let their work speak for itself, "turning what you know into reputation without self-promotion." Both descriptions are the listing's own claims.